**`canonicalModel` on `ModelUsage`**

`canonicalModel` is an optional string in `ModelUsage`, the per-model usage statistics that the Claude Agent SDK for TypeScript returns in result messages. It holds the canonical model ID used by the pricing lookup. This ID is not always identical to the raw model string that keys the entry: a provider-specific ID or an alias are two cases where they can differ. The field requires Claude Code v2.1.218 or later.

```typescript
// Field of ModelUsage
canonicalModel?: string;
```